Halfway through a long planning conversation with his Python agent, a game designer named Otis reaches a point where two level layouts look equally promising. To compare them, he has been replaying the whole conversation from the beginning with a different last message each time.

Session forking in the Claude Agent SDK for Python suits this need. A session is a conversation with the agent that can be resumed later. Version 0.1.0 added the `fork_session` option: resuming a session with it branched the conversation, so that different approaches could be explored from the same starting point. Otis resumes his planning session with `fork_session` to pursue the first layout, then does the same again for the second. Both branches begin from the shared planning. The option requires version 0.1.0 or later.